Lena builds an app for property inspectors. She wants Claude to look at photos, point to where its answers come from, reason longer on hard cases and handle the same long instructions she sends with every request.

Those four topics sit together in "Features of Claude", a section of the Claude Academy course "Claude with Google Cloud's Vertex AI". Its lessons are Extended thinking, Image support, Citations, Prompt caching, Rules of prompt caching and Prompt caching in action. Photos lead her to Image support, sourcing to Citations, harder reasoning to Extended thinking, and the repeated instructions to the three prompt caching lessons. The section is the sixth in the course and ends with a quiz on features of Claude.